# Worked example: rolling out an internal Claude Code plugin and finding it in telemetry

A platform team keeps a linting plugin in its own marketplace, the catalog Claude Code installs plugins from. The marketplace doesn't use a name reserved for Anthropic, so it is third-party. The plugin ships a hook, a shell command that runs after a tool call. The company exports Claude Code's OpenTelemetry events to its own backend.

**Step 1: require the plugin.** The administrator force-enables it in managed settings, which turns it on for the organization.

**Step 2: narrow the hooks.** The administrator also limits hooks to those that come from managed settings and from force-enabled plugins. The linting hook qualifies because of step 1.

**Step 3: check the rollout.** The team opens the plugin loaded events and can't find the plugin's name. These are the values recorded for it:

```text
plugin.name       third-party
marketplace.name  third-party
plugin.scope      org
```

Nothing is broken. The plugin loaded event gives real plugin and marketplace names only for the official tier. For community-tier and third-party-tier plugins, both name fields hold the literal string `third-party` unless `OTEL_LOG_TOOL_DETAILS=1` is set.

**Step 4: read the scope.** The masking leaves `plugin.scope` intact, and that field reports where the plugin came from. The value `org` marks a plugin that managed settings enable, while `user-local` marks any other third-party plugin. Other values exist beyond these two. Filtering on `org` separates plugins the administrator enabled from third-party plugins that developers added themselves.

If the administrator later enables a second third-party plugin, both will show `org` and the same masked name. Telling them apart by name then takes `OTEL_LOG_TOOL_DETAILS=1`.